**New to this: how do I tell Anthropic's Terraform provider which Slack channel to set up for Claude Tag?**

Fill in the `slack` block of the `anthropic_beta_claude_tag_slack_channel` resource with two required strings, both of them Slack's own identifiers. `channel_id` identifies the channel and starts with `C` or `G`. `workspace_id` identifies the workspace that the channel is in and starts with `T`.

```terraform
slack = {
  channel_id   = "C0456EFGH"
  workspace_id = "T0123ABCD"
}
```

Your organization must own the workspace. The `slack` block cannot be updated in place, so changing it destroys and re-creates the resource. These values differ from the resource's read-only `id`, which starts with `slch_`.